The Managed Agents API is the API through which prebuilt self-hosted workers are supported. These workers are the `ant` CLI and SDK (Python, TypeScript, Go) processes that claim Claude Managed Agents sessions from a queue and run their tool calls in a self-hosted sandbox. Support covers two platforms, the Claude API and Claude Platform on AWS. On each of them the status is beta, and it is listed for all models.